**If the launch tool returns instantly, how does the lead ever see the subagent's output?**

*I get the idea of not making Claude Fable 5.1 wait on its helpers, but I'm confused about where the answer goes when it finally arrives.*

It goes in a `user` message. In a non-blocking setup, the tool that starts a subagent has already returned by the time the work is finished. Once a given subagent's result is ready, your harness passes it to the Claude Fable 5.1 lead agent (the model that delegated the task) in a later message with the `user` role. Do this for each subagent. In the meantime, the lead is free to continue with other parts of the coding task.